The Alpha Vantage MCP Server, listed in the Claude marketplace, handles several kinds of corporate event and ownership data. It can ingest earnings call transcripts and track calendars of earnings and IPOs (initial public offerings). It also monitors insider transactions and institutional holdings, and it lets a user review stock splits and dividends.